When a check fails on a pull request, or a reviewer comments on it, something has to be fixed. Cosmos by Harness assigns that job to an agent, which makes the fix on that same pull request. According to its Claude Marketplace listing, the product also gives a substantive first-pass review to every pull request. The listing groups the review and the follow-up fixes under the name "Review that follows through".